**Okta Identity Security Posture Management and Claude**

Okta's integration with the Claude Compliance API, Anthropic's API for monitoring Claude activity, brings Claude usage within Okta Identity Security Posture Management. Security and compliance teams can contextualize Claude user activity with signals from other identity platforms, SaaS tools, and cloud providers. They can detect misconfigurations and risks such as overprivileged users, dormant accounts, and unused admin keys, then remediate issues by severity. The offering is announced as soon available in beta to select customers who use Okta Identity Security Posture Management alongside either Claude Enterprise or Claude Platform.